**The `anthropic-org-<ORGANIZATION_UUID>` label**

`anthropic-org-<ORGANIZATION_UUID>` is the organization label that a Google Cloud KMS key must carry for Anthropic's customer-managed encryption keys (CMEK). Its value is `true`, and `<ORGANIZATION_UUID>` is the Anthropic organization ID in lowercase, without the `org_` prefix. An existing key can be used once the label has been added. A new key gets it through this flag on `gcloud kms keys create`:

```bash
--labels=anthropic-org-<ORGANIZATION_UUID>=true
```